Full control mode is the current name for the earlier form of Claude's computer use, the feature that lets Claude operate apps on a computer. Before Anthropic introduced Background mode on September 2, 2026, computer use took over the user's screen, mouse, and keyboard. That behavior is what the name Full control mode now refers to, as distinct from Background mode, in which the user keeps working in another window.